**Q: I work in IT for a state agency and someone mentioned an Anthropic webinar about updating old government systems with Claude. Is it just Anthropic staff talking, or does anyone from government actually speak?**

A government technology leader is on the program. In the on-demand webinar "Best Practices for Government: IT Modernization with Claude," Chris Tonjes, Chief Information Officer of the DC Department of Employment Services, is a featured speaker. Anthropic describes the session as a chance to hear directly from a government technology leader about modernizing a legacy system with Claude, what was learned along the way, and how peers can do the same work securely. Two Anthropic speakers are also featured: Chesley Chan, Technical Staff, Public Sector, and Michael Caracciolo, Marketing, Public Sector.